**Briefing: Claude Code 2.1.178 for repositories with nested `.claude/` directories**

Claude Code 2.1.178 set rules for projects that keep more than one `.claude/` directory at different depths, and it changed workflows, permission rules and bug reports in the same release.

*Skills.* Skills stored in a nested `.claude/skills` directory now load when work is being done on files there. If a nested skill shares its name with another skill, the nested one appears as `<dir>:<name>`, so both stay available.

*Agents, workflows and output styles.* These resolve a name collision differently from skills. The one closest to the working directory wins. When a workflow is saved at project scope, it goes to the closest existing `.claude/workflows/`.

*The workflow keyword.* A prompt used to trigger the keyword on any mention of the word. From 2.1.178 only explicit phrases such as "run a workflow" or "workflow:" do so, and the keyword is shown with a purple shimmer highlight.

*Permission rules.* A rule can now match a tool's input parameters with the `Tool(param:value)` syntax, in which `*` serves as a wildcard. The example in Anthropic's changelog targets the Agent tool's model parameter in order to block Opus subagents:

```
Agent(model:opus)
```

*Bug reports.* The `/bug` command requires a description before it submits, and it no longer takes model-refusal text as the title of the GitHub issue.